**When an unanswered call stops mattering, and when it doesn't**

Two events end the wait for a tool call from a dynamic workflow run's thread in Claude Managed Agents (beta): the run finishing with that thread, and the run ending. Either makes the call void, meaning the server writes no result for it. A tool result sent afterward can draw a 400, while a late confirmation draws a 200 that says nothing about whether the tool executed. An interrupt (`user.interrupt`) isn't one of those two events, and after one the call might still need your answer.